A build engineer is asked whether a reported stack overflow "actually matters in release builds", and realizes the bug report never mentioned how the binary is compiled. The Claude Cookbook's vulnerability detection agent, a Python Claude Agent SDK recipe from April 22, 2026, shows a draft that raised this gap itself.

In the sample run, `claude-opus-4-7` drafted a threat model from `canary.c` alone and put two build questions among its open questions for the application owner. The first asked whether production builds enable `-fstack-protector-strong`, `-D_FORTIFY_SOURCE=2`, PIE, RELRO, ASLR or CFI, because those materially change the exploitability of the stack overflow in `parse_bravo` and the usefulness of the leaked heap pointer. The second asked which allocator is in use (glibc ptmalloc, musl, jemalloc or hardened_malloc), because exploit primitives for the use-after-free in `parse_charlie` differ by allocator. The engineer can supply such answers in the recipe's follow-up interview turn.